**Why does a harmless "never mind, new question" get rejected right after a policy denial?**

With Inference hooks, a Claude Enterprise feature, Anthropic sends governed requests to your organization's AI security server for an allow or deny verdict before inference runs. Every request carries the whole conversation, not only the newest turn. The message that was denied earlier therefore travels along with each later one, and a server that evaluates the full transcript denies those later requests as well.

The way forward is to take the denied content out of whatever the app sends next. That includes any file Claude would read again. The exact steps differ between claude.ai, Claude Code, Cowork and Claude Tag.